An IT lead at a publishing house wants Claude to reach several internal APIs, so she plans to save typing with one wildcard, `*.example.com`. Her sign-in server, which hands out access tokens, lives at `auth.example.com`, inside that wildcard.

She is connecting an authorization server through Claude Tag's **Federated agent access** page, which needs an organization Owner or an admin with full Claude Tag management permission. The connect dialog accepts allowed hosts that cover the token endpoint's host only when **Allowed API paths** are listed too. She can list those paths, or name only the API hosts and leave the token endpoint's host uncovered.

The same rule is checked again on every request. A connection that covers its token endpoint's host with no listed paths gets HTTP 403 each time, because the access token must never return to the server that issued it.